The Compliance API has to be on for an organization before its Activity Feed records anything about Agent Skills on Claude Platform. While it is on, the feed captures when Skills and Skill versions are created or deleted, whether the change came from the Claude Console, a CLI sign-in, or a Developer API key. Operations performed while the Compliance API is off are never recorded, and they can't be recovered afterward. An organization that plans to rely on this audit trail sets up the Compliance API first.